**Questions and answers on the types in the Claude API's beta IP Allowlist**

The Claude API's beta IP Allowlist covers an organization's list of IP ranges. Its types all have names that begin with `BetaIPAllowlist`.

*Which types are unions, and what are their variants?*
There are two. `BetaIPAllowlistAdminAccess` takes one of two forms, `BetaIPAllowlistAdminAccessAnyAddress` or `BetaIPAllowlistAdminAccessListedAddressesOnly`. `BetaIPAllowlistEnforcement` also takes one of two forms, `BetaIPAllowlistEnforcementEnabled` or `BetaIPAllowlistEnforcementDisabled`.

*What are the types that end in `ErrorDetails`?*
They describe the `details` object attached to an error. Each one is an object with an `error_code` field, and some add fields that describe the problem.

*Which details types have only the error code?*
Four of them do: `BetaIPAllowlistBusyErrorDetails` (`ip_allowlist_busy`), `BetaIPAllowlistCannotRemoveLastRangeErrorDetails` (`ip_allowlist_cannot_remove_last_range`), `BetaIPAllowlistChangesDisabledErrorDetails` (`ip_allowlist_changes_disabled`) and `BetaIPAllowlistVersionMismatchErrorDetails` (`ip_allowlist_version_mismatch`). The whole of the first one, for example, is this:

```json
{ "error_code": "ip_allowlist_busy" }
```

*What does a details type with an extra field look like?*
`BetaIPAllowlistTooManyRangesErrorDetails` is one case. It accompanies `ip_allowlist_too_many_ranges`, an HTTP status 400 error that means the list would grow past the most ranges it can hold. Alongside `error_code`, it has the number `max_ranges`, which states how many ranges the list can hold at most.